A request header value configured for an OpenTelemetry destination on Claude Platform never comes back in an API response, since it is write-only. Those headers, together with the name and endpoint URLs, are among the OpenTelemetry destination settings. Anthropic's key protects these settings, and the organization's own key under CMEK (customer-managed encryption keys) doesn't apply to them.